If Claude Code should not launch at all when its Bash sandbox fails the startup check, the key to set is `sandbox.failIfUnavailable`. The refusal does not apply in an Anthropic-hosted environment. A different need, letting Claude Code run particular commands outside the sandbox, is met by naming those commands in `sandbox.excludedCommands`. Neither key is tied to one file. You can place them in `~/.claude/settings.json` for the user, `.claude/settings.json` for the project, `.claude/settings.local.json` for local settings, or in organization-deployed managed settings.